**Q: Amplitude connector's in my Claude Tag bundle and restricted to GET, but no channel can use it. What did I miss?**

Most likely the bundle has no places yet. A new bundle in Claude Tag applies nowhere until you say where it should apply. On the bundle's page:

1. Under **Where it applies**, click **Add place**.
2. Choose a workspace or channel under **Where**.
3. Click **Add**.
4. Click **Save changes** to save the places.

The bundle, and the Amplitude connector in it, then applies in the place you chose and in every channel beneath it. Because read access includes raw event export and individual users' event streams, choose only places whose members may see that data.